**From a bug report in Slack to a draft pull request**

When a Slack thread describes a bug and you want a draft PR that fixes it, tell Claude which repository to work in and what to hand back. One sentence covers the repository, the reproduction, the fix, and the deliverable:

```text
in acme/data-pipeline, reproduce the bug in this thread, fix it, and open a draft PR
```

That message is Claude Tag's starter prompt for fixing a bug, with `acme/data-pipeline` standing in for your repository.